# Decision guide: what enters a morning-plant-pulse reply

Anthropic's Claude for Manufacturing plugin has a skill, morning-plant-pulse, that builds a plant's Operations page from files written by its compute engine, `pulse_compute.py`. These questions settle how Claude treats the roll-up files and the day record, which is the entry for one production day in `day_records.json`.

**Should `periods.json` or `figures-short-page.csv` be read into the reply?** No. The engine writes both for the short Operations page (`short-page.md`), and the script `render_short.py` is their reader. The full page does without them.

**What is in those files?** For every production day, `periods.json` has three roll-ups with their partial marking: Day, Week running Monday to Sunday, and Month-to-date. Each value in the roll-ups also appears in `figures-short-page.csv`.

**May Claude edit a day record before storing it?** Only in one way. Commitment impact that Claude traced goes into the day's `exceptions`. Apart from that, the records are stored as the engine wrote them.

**How much of the record does the reply show?** That depends on the reply. Normally it is one line giving the key, `data_complete`, the gap, and stored or not. If the reply prints the page in full, the record takes the same form as on the page: the field and value table from `shared/replies.md`, with plain values such as `data_complete | false`. YAML and JSON blocks are ruled out.

**Can the reply say the day was saved?** Only once a `set` has returned in this run. Before that, the record's status is *computed, not stored*. When a run could not publish, the skill forbids the wordings "is stored" and "was saved".